A restaurant group wants its table-side wine-pairing assistant to reply within four seconds and has set a cost limit per task. After testing on the Claude API, including an option that costs more, the developer finds the cheapest-to-run configuration is also the quickest one under the limit, and wonders what to put in the second column.

When a paid lever was measured, a latency report sets the best result at no more than today's cost beside the best within the cost limit. One configuration can be both, and the report then says so plainly. Because a target was given, each result is marked as meeting the four seconds or not.

The developer also recommends one configuration and says what would change that choice. The decision itself stays with the restaurant group.